**`CLAUDE_CODE_SESSION_ID`**

`CLAUDE_CODE_SESSION_ID` is an environment variable present in the subprocess environment of Claude Code's Bash tool. Its value matches the `session_id` that Claude Code passes to hooks, so a shell command and a hook see the same identifier for a session. Claude Code 2.1.132, released on May 6, 2026, added it.

```bash
echo "$CLAUDE_CODE_SESSION_ID"
```